**My agent loop answers every tool call with a `tool_result`. Now I see an ID starting with `srvtoolu_` in Claude API responses. Do I answer that too?**

Don't answer it. That ID belongs to a `server_tool_use` block, which is how Claude's call to the tool search tool shows up in the response:

```json
{
  "type": "server_tool_use",
  "id": "srvtoolu_01ABC123",
  "name": "tool_search_tool_regex",
  "input": {"pattern": "weather", "limit": 10}
}
```

Anthropic's servers execute the search, and its output comes back in a `tool_search_tool_result` block. There is nothing for your code to run, and the API rejects a request that includes a `tool_result` for a `srvtoolu_...` ID. Your loop should send results for the regular `tool_use` blocks that call your discovered tools.